SEP-2468, titled "Recommend Issuer (iss) Parameter in MCP Auth Responses," is a Final, Standards Track proposal for the Model Context Protocol (MCP), created 2026-03-25. It recommends that authorization servers include an `iss` (issuer) parameter that identifies which server produced an authorization response. The proposal describes `iss` as additive on the wire, which means the parameter joins the response without altering the fields that are already there. As a Final SEP it records the design as accepted, and the current MCP specification holds the authoritative requirements.